# Briefing: what the ip-legal takedown skill settles before it drafts

The takedown skill, invoked as `/ip-legal:takedown`, belongs to the ip-legal plugin in Anthropic's claude-for-legal repository. Its `--send` mode drafts a takedown notice under DMCA §512(c)(3).

**Jurisdiction.** The skill's working assumption is that §512 is US federal law and reaches service providers subject to US jurisdiction. When the service provider, the content or the infringer is located outside that jurisdiction, Claude is instructed to flag it. The reason given is that a US notice may be the wrong instrument, or may have to go out alongside a notice under a local regime. Three such regimes are offered as examples: Art. 16 of the EU Digital Services Act, the UK Online Safety Act and the India IT Rules 2021. The skill says that they differ materially in required elements, counter-notice mechanics and liability for misuse. It separates the existence of copyright, which is multilateral under Berne, from enforcement mechanics, which are specific to each jurisdiction.

**Practice context.** The skill reads four parts of `~/.claude/plugins/config/claude-for-legal/ip-legal/CLAUDE.md`:

- `## IP practice profile` supplies copyright registrations, if there are any.
- `## Enforcement posture` holds the row `Approval matrix → DMCA takedown (ordinary)`.
- `## Outputs` gives the work-product header and role.
- `## Who's using this` says whether the user is a lawyer or a non-lawyer.

**Opening steps.** Send mode then begins with four steps in order. It identifies the copyrighted work, identifies the infringing material and where it is located, runs the fair-use gate, and establishes the sender's good-faith belief.